**zoom/meetingsdk-react-sample**

zoom/meetingsdk-react-sample is Zoom's official React sample for the Meeting SDK for Web. The zoom-meeting-sdk-web skill in the partner-built Zoom plugin says it uses imperative initialization rather than React hooks. It calls `ZoomMtg.preLoadWasm()` and `ZoomMtg.prepareWebSDK()` at module level and POSTs `meetingNumber` and `role` to an auth endpoint for a signature. It then sets the display of `zmmtg-root` to block and calls `ZoomMtg.join` inside the `success` callback of `ZoomMtg.init`.

```tsx
ZoomMtg.preLoadWasm();
ZoomMtg.prepareWebSDK();

const startMeeting = (signature: string) => {
  document.getElementById('zmmtg-root')!.style.display = 'block';

  ZoomMtg.init({
    leaveUrl: window.location.origin,
    patchJsMedia: true,
    leaveOnPageUnload: true,
    success: () => {
      ZoomMtg.join({
        signature,
        meetingNumber,
        userName,
        passWord,
        success: (res) => console.log('Joined:', res),
        error: (err) => console.error('Join error:', err),
      });
    },
    error: (err) => console.error('Init error:', err),
  });
};
```